# A conversation about cursors in the Compliance API chat list

Two engineers at a Claude Enterprise organization were reviewing an export built on List chats (`GET /v1/compliance/apps/chats`).

**Priya:** The response gives me `data`, `has_more`, `first_id` and `last_id`. Where are the messages?

**Tomás:** Not in this call. Each `data` entry is chat metadata: `id`, `name`, the timestamps, `href`, `model`, `organization_uuid`, `project_id`, `user` and `tags`.

**Priya:** And `last_id` is my bookmark?

**Tomás:** Yes. Chats sort ascending by `order_by`, with `id` settling ties. Pass `last_id` as `after_id` to move toward newer chats, and save the final one for the next run.

**Priya:** I saved one under `created_at`. Can I switch to `order_by=updated_at` and keep it?

**Tomás:** No. Cursors are opaque and tied to the sort key, so the other `order_by` value rejects it with a 400. Your time bounds have to match too: `updated_at.*` goes with `order_by=updated_at`, and `created_at.*` goes with the default, `order_by=created_at`. Organization-wide queries also lack `before_id` and `project_ids[]`.

**Priya:** My test run under `updated_at` returned a chat I already had.

**Tomás:** That is expected. A chat moves ahead of your cursor when it gets a new message, enters or leaves a project, or is deleted in claude.ai. Write results idempotently, keyed on the chat `id`. A rename, or another edit of that kind, is not guaranteed to bring it back.

**Priya:** For a legal hold on a few custodians, could I add `user_ids[]` and an `updated_at.gte` bound?

**Tomás:** That combination is deprecated, and after September 22, 2026 it is rejected with a 400 error. Run the organization-wide `order_by=updated_at` walk and pick the custodians' chats out of its results. The user-filtered listing is still the right tool for exports ordered by `created_at`.